**Q: Chained MCP calls in a Claude Code plugin workflow: parent resource first, metadata last, right?**

Right. In the "Multi-Step Workflow" pattern from the plugin-dev toolkit's mcp-integration guide, the Execute step is a chain of calls to MCP (Model Context Protocol) tools with four parts. The command creates the parent resource, then creates the child resources, then links the resources together, and finally adds metadata. Execute is the third of the pattern's five steps: it follows Setup and Validate, and it precedes Verify and Report. In a command's Markdown instructions, the step reads like this:

```markdown
3. **Execute**: Chain of MCP tool calls:
   - Create parent resource
   - Create child resources
   - Link resources together
   - Add metadata
```